**Python SDK, string in a variable, need its Claude token count. What's the minimal call?**

Create an `Anthropic()` client, wrap the string as a user message, and call `client.messages.count_tokens`:

```python
from anthropic import Anthropic

client = Anthropic()
text = "Draft a release announcement for our mobile app."

resp = client.messages.count_tokens(
    model="claude-opus-5-6",
    messages=[{"role": "user", "content": text}],
)
print(resp.input_tokens)
```

The number lives in `resp.input_tokens`. This method of the Anthropic Python SDK calls the Claude API's `count_tokens` endpoint (`POST /v1/messages/count_tokens`). Since token counts differ by model, `model` should match what you'll use for inference. The example uses `claude-opus-5-6`, so swap in your own model ID if you run a different one.